**Why a warning alone, or a cutoff alone, falls short**

An event-ticketing agent tells Claude how many seconds have passed, and most searches wrap up nicely. Then one call hangs, and the customer waits far past the intended limit.

The elapsed time is a signal: a count the model sees and paces itself to, with nothing enforcing it. A signal alone doesn't hold when a call stalls. The opposite design fails differently. A stop, meaning a limit enforced by the code or the Claude API that the model can't see, ends the task with no answer when used alone.

The two kinds work best together. The developer keeps the clock so that Claude can finish in time, and adds a task timeout in code for the stalls. The other pairs follow the same pattern: `max_tokens` with a task budget, and a call cap with a last-call message.